**`tool()` in the Python Agent SDK**

`tool()`, imported from `claude_agent_sdk`, defines an MCP (Model Context Protocol) tool in the Python Agent SDK. Calling it with a name, a description and an input schema returns a decorator. Applied to an async function, that decorator wraps the implementation and produces an `SdkMcpTool` instance. The wrapped handler takes one `args` dictionary holding the inputs and returns a dictionary with a `content` list.

```python
from claude_agent_sdk import tool
from typing import Any


@tool("greet", "Greet a user", {"name": str})
async def greet(args: dict[str, Any]) -> dict[str, Any]:
    return {"content": [{"type": "text", "text": f"Hello, {args['name']}!"}]}
```